Code that Claude Code writes for a new feature can rest on two earlier pieces of work: the context Claude has been given and a plan worked out with the developer. Arranging the session so that both come before implementation produces the three-step workflow recommended for Claude Code, which runs in this order: feed in context, have Claude plan a solution, then ask it to implement that solution.